A developer who built a real-estate listing writer wants to check its usage. He goes to the Claude sign-in page and types his work email address, expecting to find the organization that his app uses.

That route doesn't work for his setup. The app runs on Claude Models on Google Cloud (Anthropic managed), the Claude API run by Anthropic and reached through a Google Cloud project. With this offering, an email address can't be used to sign in to the Anthropic organization that was created for the project.

The way in starts from Google Cloud. He opens the Claude page in the Google Cloud console, selects his project and **Anthropic managed**, and clicks **Open Claude Console**. Google Cloud checks his IAM access, then redirects the browser to `platform.claude.com`, already signed in. Of the predefined roles, only `roles/claude.admin` on the project passes that check.